Aiko is starting a server that checks translation files, and it has to know which folder to work in. An older tutorial has the server obtain this from the client through a dedicated protocol feature, and she wonders whether to copy that approach.

That Model Context Protocol (MCP) feature is roots, a client feature, and it is deprecated as of protocol version `2026-07-28`. New implementations should pass directories or files in one of three other ways: through tool parameters, through resource URIs, or through server configuration.

For Aiko, the choice follows her workflow. If the folder changes with each job, her checking tool (a function that the AI application invokes with `tools/call`) takes the directory as a parameter. If the files are exposed as resources, their URIs identify them. If the server always works on one project, she sets the directory in its configuration.